**Q: How is Claude supposed to produce the Word file in the initiating-coverage skill? Which tools do what?**

Programmatically, using its DOCX and XLSX skills. That is the second assembly principle in the Task 5 (Report Assembly) reference of the equity-research plugin in Anthropic's anthropics/financial-services repository, which tells Claude not to copy/paste manually or describe what should be done.

The DOCX skill handles Word documents. It converts the Task 1 research markdown to Word formatting, inserts the Task 4 chart images, creates tables, formats text, headers, footers and page numbers, and adds hyperlinks. The XLSX skill reads Excel files. It extracts tables from the Task 2 financial model, reads the Task 3 valuation tabs and pulls historical financials from Task 1.